"Tying it all together," a lesson in Claude Academy's AI Fluency for K-12 Educators course, identifies the skill that an educator builds with the 4D workflow (Delegation, Description, Discernment, Diligence). One of its key takeaways reads: "The skill you build here is owning the process, not the output." The lesson's exercise accordingly has educators keep a record of how they reached their result.